Two services at a car-rental company show live replies from the same Claude Managed Agents support agent. The Go service just needs running text, while the other keeps fragments in its own structure. Both teams wonder how much fragment tracking they must write by hand.

For event deltas (beta, header `managed-agents-2026-04-01`), every SDK that supports them includes an accumulator helper. It handles the bookkeeping for `index` (`Index` in C# and Go), the field that names which content block a fragment extends. The Go team can rely on that helper.

The team with custom needs can use the manual pattern, which works in every language and applies to the generated event types. Hold preview text in a temporary map keyed by `(event_id, index)`, treat the buffered event, such as `agent.message`, as the record, and reconcile the two for each model request.